# Which field answers which question? A guide to List Session Threads on Amazon Bedrock

The beta Claude Managed Agents API on Amazon Bedrock lists a session's threads at `GET /anthropic/v1/sessions/{session_id}/threads`. The entries below match common questions about a thread's agent to fields. Paths and values come from Anthropic's sample response, so other threads can show different values.

**Which agent is on this thread?** Open the thread's `agent` object. Use `agent.name` for a readable label and `agent.id`, prefixed `agent_`, for the identifier. `agent.version` gives the version, and `agent.system` holds the system prompt.

**Which model does the agent use?** Read `agent.model.id`. The sample value is `us.anthropic.claude-sonnet-5-5`.

**What effort and speed are set?** Both are under `agent.model`, but their shapes differ. `effort` is an object, `{"type": "low"}` in the sample, whereas `speed` is a plain string such as `"standard"`. A fourth key, `inference_geo`, sits in the same object.

**What kind of toolset is attached?** Inspect the `type` of each entry in `agent.tools`. The sample has one entry, `agent_toolset_20260401`.

**What are the toolset's default settings?** See that entry's `default_config`. In the sample it contains `"enabled": true` and `"permission_policy": {"type": "always_ask"}`. A `configs` array sits beside it and is empty in the sample.

**Are skills or MCP servers configured?** Check the arrays `agent.skills` and `agent.mcp_servers`. The sample agent has neither.

**What state is the thread in?** Leave the `agent` object and read the thread's own `status`, for example `"idle"`, along with `updated_at` and `archived_at`.